`SUBAGENTS` in a breakout's `config.py` selects among six pre-built sub-agents in Anthropic's Python Agent SDK workshop (`anthropics/agent-sdk-workshop`), and the model for all six is haiku. `researcher` gathers info on a focused question. `summarizer` condenses long content into key points. `classifier` categorizes or routes items. `verifier` fact-checks specific claims. `writer` polishes rough notes into clean prose. `procedure_runner` walks through checklists step by step.

```python
SUBAGENTS = ["researcher", "verifier", "writer"]
```